**Q: I'd like Claude Code to search only a few sites I trust, and also to skip one particular site, all in the same search. Can it do both?**

It can do either one, but not both in the same call. Claude Code's WebSearch tool gives Claude two ways to scope results by host:

- `allowed_domains` includes only the hosts in the list.
- `blocked_domains` excludes the hosts in the list.

A single WebSearch call can't carry both lists. For your case, `allowed_domains` alone is enough: if it names only the sites you trust, the site you want to skip is already left out. Choose `blocked_domains` when you want a broad search that excludes certain hosts.